Marcus leads a team whose repository holds a dozen helper agent definitions, each naming its own model. For a comparison run he wants every helper on a single model, and he has been editing each definition by hand and reverting afterward.

An environment variable in Claude Code does this without the edits. Version 2.1.257 (September 1, 2026) added `CLAUDE_CODE_SUBAGENT_MODEL_FORCE`, which applies `CLAUDE_CODE_SUBAGENT_MODEL`, or the main model, to every subagent. It ignores both per-spawn model overrides and those in agent definitions.

Setting `CLAUDE_CODE_SUBAGENT_MODEL` alone is not enough. Version 2.1.251 (August 28, 2026) had changed that variable to set only the default subagent model, so an agent definition's `model:` and an explicit per-spawn model take precedence over it. Marcus names the model in `CLAUDE_CODE_SUBAGENT_MODEL` and sets `CLAUDE_CODE_SUBAGENT_MODEL_FORCE` so the choice applies to all subagents.